A score of 5 or 6 on a single dimension of AI readiness marks an organization as "Transformation ready" in that area. Scoring 3 or 4 puts it at "Growing capability," while a 1 or 2 means "Building foundation." This three-level scale, running from 1 to 6, applies to all eight dimensions of the organizational readiness matrix that Anthropic includes in its Enterprise AI Transformation Guide.